# Troubleshooting: members cannot get a Claude Enterprise plugin, or get the wrong access

These entries cover access problems for plugins managed with the Plugins API (Claude Enterprise organizations only). Installation settings govern organization-owned plugins, and shares govern member-owned ones.

**A plugin just created through the API is invisible.** New API-created plugins hold no installation settings, so they take the default of their marketplace, the container they live in. Unless someone has set that default, it is `not_available`, which hides the plugin. Look the plugin up with `GET /v1/organizations/plugins/{plugin_id}` and read `organization_installation_preference`. That value comes from the plugin's own organization-wide setting first, then the marketplace default, then `not_available`. Give the plugin an organization-wide setting to fix it.

**The plugin no longer follows its marketplace default.** `organization_installation_preference_inherited` is `true` only while the value comes from the default. Setting an organization-wide value ends the inheritance. Remove that setting with `DELETE /v1/organizations/plugins/{plugin_id}/installation_settings/{target}` to return to the default.

**The plugin is `required`, yet pilot testers only see it as installable on request.** Their group probably still holds `available`. A group setting overrides the organization-wide value for the group's members, even when the group setting is less permissive. Finish the rollout in order: set the organization-wide value, then remove the group's setting.

**A share is listed, but the recipient has no access.** For a plugin whose `owner.type` is `user`, the owner shares it in claude.ai with everyone, a group or named members. If the organization has switched off that kind of sharing, `GET /v1/organizations/plugins/{plugin_id}/shares` keeps returning those shares although they grant nothing. The list does not indicate the setting's state, so check the claude.ai settings. The API reads shares and cannot edit them.